Anthropic Interviewer collects responses through detailed user research interviews, which it conducts automatically and at scale using Claude. One thing Anthropic does with those responses is learn about the wants and needs of its users. The tool runs on Claude Free, Pro and Max, and is not currently available for commercial products such as Claude for Work and the Anthropic API.